**I've shipped single agents on the Claude Agent SDK and now want to coordinate a lot of subagents together. Has the Claude Code team written about how they handle that?**

They have. The Claude Code team uses dynamic workflows to orchestrate many subagents at once, and a blog post on agent harness design describes how: https://claude.com/blog/a-harness-for-every-task-dynamic-workflows-in-claude-code.

Subagents are specialized agents spawned for focused subtasks. They are one of the Claude Code capabilities available in the Agent SDK, which you program in Python or TypeScript. The Claude Code docs have a Subagents page on that capability, while the blog post covers the team's own approach to orchestrating many of them.